**A colleague swears she enrolled in a Claude Academy course, but our enrollments API pull doesn't show it. Why would that happen?**

The List Academy Enrollments endpoint (`GET /v1/organizations/academy/enrollments`, for Claude Enterprise organizations only) doesn't return everything a person ever signed up for. It includes an enrollment only when two things are true: the person is a current member of your organization, and the enrollment counts toward your organization.

The second condition is the one to check here. An enrollment usually counts toward the organization that the member was signed in to when they enrolled. If your colleague was signed in to a different organization at that moment, her enrollment would usually count toward that one, and your list would leave it out.